**Q: In a Claude Desktop Code session, Claude's edits to one of our workspace folders are being refused. The folder is listed in `allowedWorkspaceFolders`, so shouldn't that be enough?**

Being listed isn't enough if the folder is marked read-only. Look at its `mode`. Claude Desktop v18.19841.1 (2026-12-01) changed `allowedWorkspaceFolders` so that the app refuses changes by Claude's file tools to a folder whose `mode` is `ro`.

This rule holds where Claude Code managed settings apply, whether on the computer itself or on a Linux or macOS SSH host. If you want Claude to edit the folder, set its `mode` to `rw`.